# Briefing for attorneys: reading the transfer findings in a dpa-review memo

**Subject.** The dpa-review skill belongs to the privacy-legal plugin in Anthropic's claude-for-legal repository. It produces a review memo on a Data Processing Agreement (DPA), and this briefing covers what an attorney should expect when that agreement involves international data transfers.

**Mechanisms in view.** A transfer mechanism is what makes the cross-border transfer lawful, and the skill's examples are derogations, BCRs, the UK Addendum or IDTA, and Standard Contractual Clauses (SCCs). For SCCs, the applicable version and module are part of the finding.

**The red rating.** An international transfer combined with a missing mechanism is rated 🔴. The skill's reasoning is that no lawful transfer mechanism exists in that situation.

**Citations and currency.** Claude is instructed to back its transfer research with pinpoint cites to primary sources, namely the regulation, Commission decision, regulator guidance or controlling case law, and to verify that they are current. New Commission decisions, court rulings and regulator guidance alter adequacy decisions, SCC versions and required supplementary measures, which is why the check exists. Points of uncertainty are to be flagged for attorney verification.

**The attorney's decision.** The review ends with a next-steps decision tree built per the `## Outputs` section of CLAUDE.md and tailored to what the review found. Its five default branches (draft the X, escalate, get more facts, watch and wait, something else) are only a starting point. In the skill's words, "The tree is the output; the lawyer picks."